Conference organizers hand long briefs to a venue-scouting assistant built on Managed Agents. The developer would like to learn how big a brief is before work begins and goes looking for a measuring call within Managed Agents.

There is none to find: token counting, which determines a message's input tokens before sending, has the status Not available for Managed Agents. Its status for the Messages API is Available, on all models on the Claude API.

What the developer can count is a Messages API request. This Python SDK call measures the brief as a plain message:

```python
import anthropic

client = anthropic.Anthropic()

response = client.messages.count_tokens(
    model="claude-opus-5-6",
    messages=[{"role": "user", "content": "Find venues for 300 guests near a train station."}],
)

print(response.json())
```

The returned `input_tokens` is an estimate for that message under the tokenizer of Claude Opus 5.6. It is not a count of the Managed Agents work.